`listAllConversations`, `getConversationDetail` and `deleteConversationById` are three operations in the Conversations tag of the Zoom Revenue Accelerator API. The first lists conversations, the second gets one conversation's information, and the third deletes a conversation by its ID. The Zoom plugin's `revenue-accelerator.md` reference gives their methods and paths, shown here in the same order:

```
GET    /zra/conversations
GET    /zra/conversations/{conversationId}
DELETE /zra/conversations/{conversationId}
```